Where inference runs is not entirely fixed by default on Claude Platform on AWS. Request processing, inference and storage of prompts, outputs, files, Skills and batches happen on AWS infrastructure that Anthropic uses, but a workspace older than September 18, 2026, 00:00 UTC might have that work done outside AWS. Newer and older workspaces alike can see subservices change with no notice. A developer who wants inference held to a particular geography controls it request by request, with the parameter `inference_geo`.